When a Model Context Protocol (MCP) feature turns out to present an active security risk with no in-place mitigation, Core Maintainers can approve shortening its twelve-month deprecation floor to as little as ninety days. That predictable route for retiring unsafe features is the Expedited removal clause, and it is the indirect security benefit of a policy that lists no security implications of its own. Being governance only, with no new protocol surface, transport, authentication flow or trust boundary, SEP-2596 (created on 2026-04-17) had none to identify.